**Q: My registered MCP URL does a 308 over to another hostname. I assumed redirects were transparent, so why does claude.ai give me "Authorization with the MCP server failed"?**

A redirect to a different host is not transparent for credentials. When the MCP URL registered for a Claude connector answers with a `301`, `302`, `307`, or `308` that points at another host, Claude drops the `Authorization` header as it follows the redirect. That is standard HTTP client security behavior. The target host then receives a request with no credential and responds with `401`, and the connection ends in "Authorization with the MCP server failed." The fix is to register the URL your server actually listens on, meaning the redirect's target, in place of the URL that redirects to it.